**Q: Are task budgets generally available yet? Can I use one with any Claude model?**

No on both counts. Task budgets, which give Claude an advisory token allowance for a whole agentic loop (thinking, tool calls, tool results and output), are a beta feature of Claude Platform. They work on select models rather than the entire Claude lineup, and the Messages API is the only API that accepts them. Claude Managed Agents does not offer them. Because the feature is in beta, your request also needs the `task-budgets-2026-03-13` beta header. Check your platform as well as your model, because the supported list varies: Claude Opus 5.6, for example, supports task budgets on the Claude API but is absent from the list for Microsoft Foundry (hosted on Azure).